`PermissionRuleValue` is a Python Agent SDK dataclass that represents one rule to add, replace or remove in a permission update. It has two fields. `tool_name` is a required string. `rule_content` is an optional string whose default is `None`. Instances go in the `rules` list of a `PermissionUpdate`, the dataclass used for updating permissions programmatically.

```python
@dataclass
class PermissionRuleValue:
    tool_name: str
    rule_content: str | None = None
```